**Q: I have the `enterprise_` code for our Slack Enterprise Grid. Where does it go in Claude Tag?**

An Owner in your Claude organization pastes this Grid-wide pairing code in one of two places. During setup, it goes into the **Paste the pairing code** field on the setup page. After setup, open the **Slack** page (**Claude's access > Channels > Slack**), click **Connect new** under **Connected workspaces**, and paste the code into the dialog. If a workspace you've already paired belongs to a Grid you haven't paired, the list also shows an **Enterprise Grid** row with the status **Not connected**, and **Connect** on that row opens the same dialog. Leave already paired workspaces connected while you do this.